**Specifying the exact contents of a PDF made by Claude**

A developer who knows what a receipt must say can list every line in the prompt. The Claude Cookbook's Skills notebook (October 2025, Python SDK, default model `claude-sonnet-4-6`) does this and deliberately keeps the document simple so the formatting comes out clean.

```python
prompt = """Create a simple receipt PDF:
Items:
- Product A: $50.00
- Product B: $75.00
- Product C: $25.00
Subtotal: $150.00
Tax (8%): $12.00
Total: $162.00
Use simple, clean formatting with clear sections.
"""
```

For quick generation, one line is also enough, such as "Create a professional invoice PDF for $500 consulting services". Either prompt goes in a beta Claude API request that loads Anthropic's `pdf` skill.